**How many smart reports can we run, and does it cost extra? One of ours failed yesterday and I'm worried we wasted a slot.**

The failed one didn't cost you a slot. Each Claude Enterprise organization gets up to 10 smart reports a month at no charge, and failed reports aren't counted against those 10. Unfinished reports are counted, though: a report that is waiting in the queue or still in progress takes up a slot. If you have six completed reports, two in progress, one queued and one failed this month, you have used nine. The allowance belongs to the organization as a whole and isn't granted per admin.